**How the Claude Office add-in's storage is keyed**

The Claude Office add-in's storage is keyed by the origin the add-in is served from, not by add-in ID. As the README of Anthropic's `claude-for-msft-365-install` plugin puts it, "Changing the add-in does not move or delete the data." Replacing the manifest, reinstalling, and moving between a sideloaded manifest and the store listing all leave the user's data in place.